The developer of a recipe-planning app has consented to the Advanced AI Safety Addendum and clicked **Enable** on the Claude Opus 5.6 model card, yet calls still return 403 with `requires data sharing`. The app uses Claude Models on Google Cloud (Google managed) and sends traffic to both `global` and `us`.

One step is left in turning on data sharing, which gives Anthropic access to prompts to this model and its responses. For each location used, send a `setPublisherModelConfig` request for `claude-opus-5-6` with two fields:

* `publisherModelConfig.dataSharingEnabledProvider` set to `ANTHROPIC`
* `updateMask` set to `dataSharingEnabledProvider`

This app needs two requests, one for `global` and one for `us`. The `updateMask` field matters because a request without it replaces the model's other settings, such as logging. Including it keeps the app's existing logging configuration in place.